**How much improvement does Claude's advisor tool give?**

*Is there a gain I can count on? My executor is already a strong model, so I figure an advisor adds the same boost it would for a small one.*

Don't assume a fixed boost. With the Claude API advisor tool (beta), the executor is the model doing the task and the advisor is the higher-intelligence model it consults. The benefit shrinks as the executor's own capability gets closer to the advisor's, so a strong executor has less to gain than one far below its advisor. Results are also task-dependent, which means a gain seen on one kind of job may not carry over to another. Evaluate the executor and advisor pair on your own workload.